**Federating IAM Identity Center to an identity provider**

Federation is an optional AWS setup step for Claude Desktop on 3P with Amazon Bedrock. An organization that uses Microsoft Entra ID, Okta or another SAML identity provider can configure it as the identity source for IAM Identity Center. Users then sign in with their existing corporate credentials. The steps for preparing each device are the same with or without federation.